A developer at a publishing house is converting a backlist of books to a new e-book format. Each title takes many commands and can run for over an hour. An editor then returns later with corrections, and the current script has forgotten both the earlier discussion and the working files.

Two of the workloads that Claude Managed Agents (beta) is best for appear here. One is long-running execution: tasks that last minutes or hours and involve multiple tool calls. The other is stateful sessions, which keep a persistent filesystem and conversation history across multiple interactions.

A session is a running agent instance within an environment. The developer starts one for a book and sends the conversion request as a user event. When the editor's corrections arrive, they go to the same session as further events, with the files and conversation carried over.